**`WebSearchOutput` in the TypeScript Agent SDK**

`WebSearchOutput` carries the web search results that the `WebSearch` tool returns in the TypeScript Agent SDK. It has `query`, `results` and `durationSeconds`, plus an optional `searchCount`. The `results` array is mixed: an entry is either a plain string or an object with a `tool_use_id` and a `content` array of titles and URLs.

```typescript
type WebSearchOutput = {
  query: string;
  results: Array<
    | {
        tool_use_id: string;
        content: Array<{ title: string; url: string }>;
      }
    | string
  >;
  durationSeconds: number;
  searchCount?: number;
};
```